Turning a finished Claude Code session into better project memory takes five steps in one of Anthropic's plugin commands. Claude first reflects on missing context, next locates the CLAUDE.md files, and then drafts the additions. It shows the proposed changes before touching any file, and applies them last, with the user's approval. That sequence defines the `/revise-claude-md` command, which comes with the claude-md-management plugin in the claude-plugins-official GitHub repository.